**Zoom for Government (ZFG) with the Meeting SDK for Web**

Zoom for Government (ZFG) can be used with the Zoom Meeting SDK for Web in two ways, according to the zoom-meeting-sdk-web skill in the partner-built Zoom plugin. The first option is to install the ZFG-specific npm package. The second is to configure the ZFG endpoints manually in the app's code. For the package route, the skill's example pins version `3.11.2-zfg` of `@zoom/meetingsdk`:

```json
{
  "dependencies": {
    "@zoom/meetingsdk": "3.11.2-zfg"
  }
}
```